Running into usage limits sooner than expected often follows from the kind of work you give Claude, because a multi-step task costs more usage than a brief question. Look at Settings > Usage to see where you stand. Then combine related jobs into a single task and move unrelated jobs to a new conversation. These are the recommended steps for Claude Cowork, which runs multi-step tasks such as creating files or running code.